# Handover note: moving the report generator to a cloud platform

Our report generator produces long documents with Resumable Messages, a beta feature in which a paused response carries a resumption token. The job doesn't use the SDK's automatic resuming. It enables the feature on its first request and keeps returning each paused response's token until the turn finishes. These items need attention before the move.

**Credentials.** During development on the Claude API, we signed in interactively with the CLI, and requests took their access token from that sign-in. Other Claude API credentials are also possible. On a cloud platform, the job authenticates with that platform's own credentials.

**Platform rules.** Read the Resumable Messages rules for cloud platforms before the first run, because some of them protect against losing a token or paying more. The feature is in beta on Amazon Bedrock, Claude Platform on AWS, Claude Models on Google Cloud (Anthropic managed and Google managed) and Microsoft Foundry. On Amazon Bedrock it isn't available in AWS GovCloud, and `bedrock-runtime` supports it through InvokeModel only, not Converse.

**Timeouts.** If the HTTP client in the new environment limits how long an entire request may take, raise that limit to at least the server timeout, the point at which the API can pause a turn on time. The client has to wait for the response that holds the token.

**Spending.** Every request that the API serves is billed, and retries count. Keep a budget for each turn. Treat retries with care for a second reason: repeating a failed resuming request can run server tools again.

The credential, platform and timeout items still apply if we later switch to automatic resuming.